**Session budgets: platform availability and data retention**

Session budgets, the spend caps for Claude Managed Agents sessions, have beta status on three platforms: the Claude API, Claude Platform on AWS, and Claude Models on Google Cloud (Anthropic managed). On data retention, Managed Agents is not eligible for zero data retention (ZDR). The single exception is self-hosted Managed Agents under Legacy ZDR. Sessions are stateful resources, and a session's transcript persists until you delete it.